**Questions and Answers: Working in Unfamiliar Code With Claude Code at Anthropic**

*Where do these accounts come from?*
Anthropic interviewed employees across the company and published the results on July 24, 2025, under the title "How Anthropic teams use Claude Code."

*How did new hires learn a codebase?*
New data scientists on the Infrastructure team gave Claude Code the entire codebase in order to become productive quickly. Claude read the codebase's CLAUDE.md files, identified the relevant ones, explained data pipeline dependencies and showed which upstream sources fed into dashboards. Anthropic said this replaced traditional data catalog tools.

*What did Product Engineering do first on a new task?*
It opened Claude Code, which the team called its "first stop" for any programming task, and asked which files to examine for bug fixes, features or analysis.

*Did that team need outside help with bugs in code it did not know?*
According to Anthropic, it did not need to rely on other engineering teams. Members asked Claude, "Can you fix this bug? This is the behavior I'm seeing," and then reviewed the solution it proposed.

*Could people build in a language they did not know well?*
Data scientists lacking fluency in TypeScript built entire React applications that visualized RL (reinforcement learning) model performance. They prompted once in a sandbox environment. If that first prompt was not sufficient, they tweaked it slightly and tried again, given how simple the task was.

*What did Anthropic conclude?*
It held that agentic coding goes beyond accelerating traditional development. The boundary between technical and non-technical work was dissolving, it said, so that anyone able to describe a problem could build a solution.